Each time a cinema's ticket-kiosk software is deployed, its maintainer opens the chat screen and types something to confirm that Claude still answers. He wants a tiny script to replace that manual check.

The most basic Claude Messages API request does the job. In the Python SDK it needs a model, a `max_tokens` value and one `user` message:

```python
message = anthropic.Anthropic().messages.create(
    model="claude-opus-5-6",
    max_tokens=1024,
    messages=[{"role": "user", "content": "Hello, Claude"}],
)
print(message)
```

What comes back is a message with the role `assistant`. Its `content` is an array of blocks, for example:

```json
[{"type": "text", "text": "Hello!"}]
```

`"Hello!"` is a sample reply from `claude-opus-5-6`, so the script checks the structure and not the wording: the role is `assistant`, and `content` holds a block of type `text`.